**`completion.total` in an MCP `CompleteResult`**

`completion.total` is an optional number in `CompleteResult`, the result a Model Context Protocol (MCP) server returns for `completion/complete` in the 2026-07-28 schema. It reports the total number of completion options available. The figure can be larger than the number of strings actually sent in `completion.values`, as in this result with three values and a total of 10:

```json
{
  "resultType": "complete",
  "completion": {
    "values": ["python", "pytorch", "pyside"],
    "total": 10,
    "hasMore": true
  }
}
```